**A Bedrock command stops before it sends anything**

Hana, a site reliability engineer, types `ant beta:bedrock:agents list` and gets no list. The `ant` CLI, the official Claude Platform command-line tool, halts and names her Anthropic API key.

Commands in the `beta:bedrock:*` family are built for Amazon Bedrock only. They go to `https://bedrock.{region}.amazonaws.com/anthropic`, where `{region}` is the region set with `ANTHROPIC_BEDROCK_REGION` or `--bedrock-region`. When other credentials are in use, these commands stop before any request leaves the machine and say which credentials were found. There is a single exception: `--base-url` given on the command line, together with credentials that are sent to that URL.

Hana wants Bedrock itself, so she removes the key that outranks it and names a region:

```sh
unset ANTHROPIC_API_KEY
export ANTHROPIC_BEDROCK_REGION=us-east-1
ant beta:bedrock:agents list
```